**`name`, `email`, `plan_interest`, `demo_requested`: a sample structured outputs schema**

`name`, `email` and `plan_interest` are string properties and `demo_requested` is a boolean in a typical raw schema for Claude structured outputs, used to pull contact details from an email. All four appear in `required`, and `additionalProperties` is `false`.

```json
{
  "type": "object",
  "properties": {
    "name": {"type": "string"},
    "email": {"type": "string"},
    "plan_interest": {"type": "string"},
    "demo_requested": {"type": "boolean"}
  },
  "required": ["name", "email", "plan_interest", "demo_requested"],
  "additionalProperties": false
}
```

Sent in `output_config.format` to Claude Opus 5.6 with an email about John Smith's demo request, it yields `{"name":"John Smith","email":"john@example.com","plan_interest":"Enterprise","demo_requested":true}`.